**CPU figures under `load_test_mode`**

With `load_test_mode` on, a Claude apps gateway returns canned replies and sends no model request to the provider. A replica's CPU per request is therefore an estimate, and it reads lower than in production, where the gateway also encrypts its traffic to the provider. On Claude Code versions before v2.1.283 the estimate reads much lower. Confirm a replica count with a small pilot against the real provider.